**Preparing a machine to run agent sessions on Modal**

Authentication with Anthropic can come from a one-time `ant auth login` or from an `ANTHROPIC_API_KEY` exported in the shell; either one is enough. On the Modal side, two commands are run:

```sh
pip install modal
modal setup
```

The machine also has to have `jq`, Python 3.12 and version 2.0 or later of the `ant` CLI. With those in place it meets the requirements of the webhook-started Modal demo in Anthropic's `anthropics/claude-quickstarts` repository.